**How should I rebuild the complete reply after streaming from Claude in Java? My plan is a map of text buffers that I merge once the stream closes.**

Skip the buffers. The Anthropic Java SDK ships a helper, `com.anthropic.helpers.MessageAccumulator`, that takes the stream events and builds the finished message for you, so joining deltas by hand is work you don't need to write. Pass each event to it and read the result after the stream ends:

```java
MessageAccumulator accumulator = MessageAccumulator.create();
try (StreamResponse<RawMessageStreamEvent> streamResponse = client.messages().createStreaming(params)) {
    streamResponse.stream().forEach(accumulator::accumulate);
}
Message message = accumulator.message();
```

Pick the class that matches your client path. `MessageAccumulator` goes with `client.messages()`. If you stream through the beta surface, `client.beta().messages()`, use `BetaMessageAccumulator` instead. Also note that `message()` throws unless the stream was read to its end.